**Built-in subagents in Claude Code**

Claude Code's built-in subagents are specialized AI assistants that Claude uses automatically when appropriate. They are Explore, Plan, and general-purpose, plus the helper agents `claude`, `statusline-setup`, `claude-code-guide`, and `web-fetch`. In interactive sessions they are registered by default. Each one inherits the permission rules of the parent conversation, and most run with a restricted tool set.